Eager to improve a support-ticket router built on the Claude API, a developer edits the prompt first, runs a handful of test tickets, and then realizes there is nothing solid to compare the new score with.

The `/claude-api hillclimb` workflow, which improves a Claude-powered app in rounds against a fixed eval, calls for a baseline before the first round. The baseline is a run of the unmodified app across the full eval set, covering the train cases and the held-out test cases alike. It uses the chosen rep count, which is the number of times each prompt is repeated. The developer reverts the prompt edit, runs every ticket at that count, and records the result in two places: the `baseline/` directory and the state file `_state.json`. The final result of the climb is the test-set delta versus this starting point.